**Q: What is `attributed_list_price`, and why doesn't it match what we paid? Some rows also have no currency.**

In the Get Project Usage response (`GET /v1/organizations/analytics/projects`, Claude API beta, Claude Enterprise plan, `read:analytics` key), `attributed_list_price` is the list-price, or rate-card, value of the requests that sessions made in the project. It's undiscounted and doesn't tie to billed spend, so a mismatch is expected. The amount is a decimal string in the minor unit of `currency`.

It is null under the same conditions as `estimated_overage_spend`: spend reporting isn't enabled for the organization, or spend data is temporarily unavailable. `currency` is an uppercase ISO-4217 code. It's always "USD" when either amount is populated, and null whenever both amounts are null.